**Cache invalidation points when async calls become ordinary calls**

Prompt cache invalidation follows the edits that turn async tool calls into ordinary single-result calls in the Claude Messages API, and its reach depends on the edit. Changes to `messages` invalidate the cache from the first edited message onward. Taking the wait tool out of `tools` invalidates it from the start. A second risk exists when Claude's responses have thinking blocks: the same edits can fail the prefix check associated with preserved thinking.